An engineering director is drafting a budget for a first Claude Enterprise contract. At a previous employer he split staff into those who only chatted with Claude and those who also coded with it, and he has started sorting his new team into the same two columns.

He can drop the spreadsheet. The two categories he remembers, **Chat** and **Chat + Claude Code**, are legacy seat types that new Enterprise contracts no longer offer. A newly signed contract uses the single Enterprise seat, which gives every member Claude Code along with Claude on web, desktop and mobile. The legacy types apply to organizations provisioned with them before the transition. HIPAA-ready Enterprise organizations are an exception: they are provisioned with separate Chat and Chat + Claude Code seats and are not eligible for the single seat.